A high school history teacher, Mr. Okafor, keeps a sticky note on his monitor listing tricks he has guessed at for getting better answers from Claude. Some seem to help and some don't, and he wants a short list he can trust.

Anthropic's guidance for prompting Claude comes down to four principles:

1. Explain the ask simply and clearly.
2. Put as much context into the prompt as possible.
3. Break a complex request into substeps.
4. Give Claude feedback on its answer.

For a unit on the Industrial Revolution, that means stating plainly that he needs a quiz, describing his tenth-grade class and what they have read, splitting the job into questions and then an answer key, and replying with corrections when a question misses the mark. All four rest on one idea: Claude works best with clear and specific instructions.